**Q: How are answers graded in mcp-builder evals? Mine include dates that could be written five ways.**

The MCP Server Evaluation Guide in Anthropic's mcp-builder skill verifies answers by direct string comparison. When an answer could be written in many formats, as your dates can, the question itself must specify the format. The guide's examples are "Use YYYY/MM/DD.", "Respond True or False." and "Answer A, B, C, or D and nothing else." Each answer should be a single value, such as a user ID or name, channel ID or name, URL, title, numerical quantity, timestamp, boolean, email address, file name or multiple-choice answer. Answers must not require special formatting or complex, structured output.